**Worked example: making Project Silvern's diligence repeatable in Claude Cowork**

A corporate associate has just finished a first review of the Project Silvern data room in Claude Cowork and expects new uploads daily. She starts by telling Claude her rules for the task, including her summary format and the provisions she flags on every deal. Then she turns the session into a skill of her own:

```
Make what we've done in this task so far into a skill called /data-room-review.
```

She reviews the result and saves it, a step needed only if Claude hasn't saved it already. Sharing the skill with the corporate team means that whoever picks up a folder runs the room the same way and the issues list reads consistently.

Her summary will be out of date once the seller adds another folder, so she asks for an artifact, which gives the deal team a single link:

```
Publish the document index and material-issues list as an artifact for the deal team. Re-run it against the connected data room and keep a short "what's new since the last run" note at the top.
```

To avoid triggering each refresh by hand, she asks for a scheduled task. Opening Scheduled in the sidebar is the other way to create one.

```
Set up a scheduled task that runs daily at 7am during the diligence window: re-run /data-room-review against the connected data room, update the document index and issues list, and note what's new since yesterday at the top.
```

Her task uses a folder on her laptop, so she leaves the laptop on and awake with the Claude desktop app open.